**To unmount a file from a live Claude Managed Agents session, do I pass the file ID from my original upload?**

Pass the resource ID instead. Each resource on a session has its own `id`, such as `sesrsc_01ABC...`, returned when the resource is added or listed, and deletes are keyed on that value. The HTTP call is `DELETE /v1/sessions/{session_id}/resources/{resource_id}`. In Python, where `resource` is the object returned when you added the file:

```python
client.beta.sessions.resources.delete(resource.id, session_id=session.id)
```

Note the argument order: the resource ID is positional, and the session goes in `session_id`. The CLI command is `ant beta:sessions:resources delete`. If you no longer have the ID, `client.beta.sessions.resources.list(session.id)` shows it. Claude Managed Agents is in beta with the header `managed-agents-2026-04-01`.